Every morning a real-estate analytics service starts one Claude Managed Agents session per property listing, about a thousand at once, then polls each for status. The developer wants a throttle based on real numbers.

Claude Managed Agents (beta) sets these requests-per-minute (RPM) limits for the Agents, Sessions and Vaults endpoints:

| Operation group | Scope | RPM |
|---|---|---|
| Create operations | organization | 300 |
| All other operations | organization | 600 |

Calls such as `client.beta.sessions.create` in the Python SDK fall under the 300 limit, so a thousand creations need to be spread over more than three minutes. Status checks with `client.beta.sessions.retrieve` fall under the 600 limit. Both limits apply per organization, so the throttle has to account for all the service's workers together. Exceeding either limit returns HTTP 429 with a `rate_limit_error`.